**Fixing a difficult PDF before sending it**

Sideways pages, hard-to-read text, unusual fonts and great length are all worth addressing before a PDF goes to the Claude API. Turn the pages upright, make the text legible and clear, stick to standard fonts, and divide a large file into chunks where necessary. These steps belong to the recommended practices for optimal results with Claude's PDF support, which processes each page as an image alongside its extracted text.